Claude Haiku 5.5 at `low` effort is the setup for a time-sensitive request in the Anthropic Python SDK. Effort, passed in `output_config`, is this model's main control for speed and cost. A `max_tokens` of 1024 leaves room for thinking, and the last line finds the text by checking each content block's `type`.

```python
client = anthropic.Anthropic()

message = client.messages.create(
    model="claude-haiku-5-5",
    max_tokens=1024,
    output_config={"effort": "low"},
    messages=[
        {
            "role": "user",
            "content": "Summarize this customer feedback in 2 sentences: [feedback text]",
        }
    ],
)
print(next(block.text for block in message.content if block.type == "text"))
```